**Design note: reference code for refusal fallback across three services**

**Context.** Three of our services call the Claude API through Anthropic SDKs: one in TypeScript, one in Go and one in Rust. We want to add refusal fallback, meaning a fallback for refused requests, and we need reference code for each language.

**What Anthropic's examples offer.** The refusal-fallback examples, also known as the `fallbacks` examples, sit under `examples/` in the SDK repositories. They present two approaches. One registers middleware on the client side. The other uses the server-side `fallbacks` parameter. Fallback state is covered as well.

**Availability for our languages.**

| Service | Repository | `examples/` directory | Refusal-fallback examples |
| --- | --- | --- | --- |
| TypeScript | `anthropic-sdk-typescript` | Yes | Yes |
| Go | `anthropic-sdk-go` | Yes | Yes |
| Rust | `anthropic-sdk-rust` | Yes | No |

Rust is the only Anthropic SDK repository without these examples. Python, Java, Ruby, C# and PHP have them too, which matters if we add a service in one of those languages.

**Decisions.**

1. The TypeScript and Go owners each work from their own repository's examples. Neither converts the other's code, because the native example is the one that gives exact syntax.
2. Both owners read the middleware example and the `fallbacks` parameter example before proposing an approach.
3. The Rust work is scheduled separately. Its owner can use the repository's runnable programs for general Rust syntax, but has no refusal-fallback program to start from.